**Finding preprints by date or subject with Claude**

To see which immunology preprints appeared within a date range, or what was submitted recently, Claude needs a search that returns DOIs, titles, authors, abstracts and categories. In Claude's bioRxiv connector, that search is the `search_preprints` tool, which can filter by subject category such as genomics or neuroscience. When the question is which subjects exist to filter on, the full list of 27 bioRxiv categories comes from `get_categories`.